A developer has working scripts that file bug tickets in Linear with the API key from her account. She copies the same key over for her new triage agent, and the connection is rejected even though the scripts keep running fine.

Her agent runs on Claude Managed Agents and connects to Linear's hosted MCP (Model Context Protocol) server:

```json
{
  "mcp_servers": [
    { "type": "url", "name": "linear", "url": "https://mcp.linear.app/mcp" }
  ]
}
```

MCP auth and REST API auth are different systems. Hosted MCP servers such as `mcp.linear.app` and `mcp.notion.com` typically require OAuth bearer tokens, not the service's native API keys, so a key that works for REST calls proves nothing about the MCP endpoint. The fix is to store OAuth credentials for the server in a vault, the Managed Agents credential store, and attach that vault with `vault_ids` when creating the session.